**Q: I want to study the retrieval pipelines from the MongoDB fraud-review cookbook for Claude Managed Agents. I assume they're in the `mongodb_on_cma` helper package?**

No, they are in the notebook itself. In Anthropic's "Fraud Review Agent with MongoDB Atlas and Claude Managed Agents" cookbook, the teaching code lives inline. Three things are defined in the notebook: the four retrieval pipeline builders, the custom-tool handlers, and the `requires_action` gate loop. The cookbook's four retrieval patterns are vector, full-text, hybrid and graph. The `managed_agents/mongodb_on_cma` package in the claude-cookbooks repository contains only setup boilerplate that the notebook imports, such as tunables, index creation and fixture loading, so reading that package will not show you the pipelines.